The monitoring dashboard for a ski resort's booking assistant counts HTTP errors and nothing else. The assistant runs on Claude Sonnet 5.6, and some of its conversations began under a reseller's account. Its developer assumes that any lost reasoning would appear as a failed call.

Two separate cases are involved. A thinking block (Claude's reasoning from an earlier turn, sent back by the app) is tied to the `system` prompt, `tools` and messages before it. Changing any of those fails the prefix check, and the request can get a 400 error; `prefix_mismatch_behavior` chooses between that error and dropping the failing blocks. A block from another account that is no longer in good standing works differently: the API can drop it, the request doesn't fail, and Claude Sonnet 5.6 answers without it. An error count misses that case, so the dashboard should also track the response's `input_transformations`.